**Post-incident review: a Claude CMEK key that would not verify**

*What happened.* An engineer created an AWS KMS key for use as a customer-managed encryption key (CMEK) with Claude Platform. Verification of the key in Claude failed.

*False lead.* The team first looked at CloudTrail, found access-denied errors and blamed them. Their presence alone proved nothing. Four such errors are expected with each check of the key in Claude, and they can be filtered out.

*Cause.* The engineer had not had the Anthropic organization ID at hand. He noticed that `AllowAnthropicCMEKDescribe`, the statement that grants `kms:DescribeKey`, has no condition, and he removed the condition from the crypto statement to match. The two statements are meant to differ. `kms:Encrypt` and `kms:Decrypt` are allowed only when the encryption context matches the organization UUID, and verification fails when `kms:EncryptionContext:anthropic:org_uuid` is missing.

*Fix.* The statement was restored to this shape:

```json
{
  "Sid": "AllowAnthropicCMEKCrypto",
  "Effect": "Allow",
  "Principal": {
    "AWS": "arn:aws:iam::915198916910:role/anthropic-cmek-client-us"
  },
  "Action": ["kms:Encrypt", "kms:Decrypt"],
  "Resource": "*",
  "Condition": {
    "StringEquals": {
      "kms:EncryptionContext:anthropic:org_uuid": ["<ORGANIZATION_UUID>"]
    }
  }
}
```

`<ORGANIZATION_UUID>` was filled with the bare UUID, leaving off `org_`, copied from https://platform.claude.com/settings/organization. In claude.ai the same value appears under **Organization settings** on the **Organization and access** page. The team also rechecked the template's other placeholder, `<AWS_ACCOUNT_ID>`, which correctly held its AWS account ID.